**Q: Long-term fundamental work, reviewers want payoff now. Advice?**

The scientific-problem-selection skill in Anthropic's bio-research plugin calls this a "time horizon mismatch," one of four common metric mismatches in its Optimization Function Selection reference. The underlying problem, as the reference diagnoses it, is that you and the reviewers hold different value systems about when impact should materialize. It recommends two moves. First, articulate your time horizon explicitly. Second, provide historical examples of similar timelines alongside that statement.